A bioinformatics researcher is deciding which programs her agent may use to download datasets. Naming the shell would cover everything in one line, and the agent also builds a helper tool in its working folder.

Both choices are ruled out by the openshell-policy quickstart in anthropics/claude-quickstarts, which caps each agent's network access with a signed file called a ceiling. An NVIDIA OpenShell network rule covers the programs it lists and every program they start. For that reason the quickstart says never to list a shell or an interpreter in a ceiling unless the task is that program.

Location matters too. Only binaries under read-only paths should be listed, never ones under `/workspace` or `/tmp`. A binary there is whatever the agent puts there.